Docker Compose installs of a Claude Enterprise MCP tunnel have two prerequisites for a connect token replacement. The tunnel must be below its tunnel client limit, because you briefly run a second tunnel client that reads the new token. All steps of the switch must also run in one shell. The steps set the shell variables `OLD` and `NEW` for the two containers, and later commands use them.